`text_editor_code_execution` lets Claude create, view and edit files in the sandboxed container of the Claude API's code execution tool. Its counterpart, `bash_code_execution`, runs shell commands there. Access to both is automatic once this single definition appears in the request's `tools` array:

```json
{"type": "code_execution_20260120", "name": "code_execution"}
```